`ant auth status` is the diagnostic command for credential trouble in `ant`, the Anthropic CLI for the Claude API. It answers two questions: which credential source won, and which workspace is active. The first answer exposes a stale exported `ANTHROPIC_API_KEY` or `ANTHROPIC_AUTH_TOKEN` that is overriding a login profile. The second explains agents, sessions or files that seem to be missing. The command reports status only, so scripts should not treat its exit code as a health check.

```sh
ant auth status
```